**Finding out why Remote Control stopped after a login problem**

When a failed login refresh ends Remote Control, your local Claude Code session carries on, and Claude Code gives the reason in two places: a warning and a line in the session transcript. To identify the cause, read the middle of the message, where phrases such as `OAuth token unavailable` or `Signed out of Claude` appear between the dashes. In the transcript, the line to look for is the one that begins with `Remote Control disconnected`.